Imagine an agent in Claude Managed Agents (beta) whose only job is editing spreadsheets. Giving it the Word, PowerPoint, and PDF expertise as well would spend a modest part of the session's context window on the instructions and metadata of each extra item, and it would lengthen the startup of the session's sandbox. Those are the two costs of attaching skills, so this agent's `skills` array should hold `xlsx` and leave out `docx`, `pptx`, and `pdf`.